# Reading the Claude Code spinner during retries

Claude Code retries transient API failures before it shows an error, and the spinner reports its progress. Two displays matter, and they mean different things.

**The retry countdown.** After an attempt fails, the spinner shows an error label followed by `retrying in Ns · attempt x/y`. The label is specific from the start in two situations: the network is down, or you have reached your plan's usage limit. Most other failures begin under the generic label `API error`, and the actual reason is revealed on the third attempt.

The number of attempts comes from the `CLAUDE_CODE_MAX_RETRIES` environment variable, which defaults to 10 and is capped at 15. When it allows fewer than three attempts, the reason shows on the last one. The cap is lifted when `CLAUDE_CODE_RETRY_WATCHDOG` is set on v2.1.199 or later, and transient errors other than capacity errors then default to 300 retries.

Since v2.1.198, the usual spinner tip is hidden during retries. If the revealed reason is a 529 overload, the line beneath the countdown tells you where to check service status. That is `status.claude.com` on the Anthropic API, and the provider or gateway host named in the message on other configurations.

**The waiting banner.** `Waiting for API response · will retry in … · check your network` appears before any failure. Claude Code has gone at least 20 seconds with no data for the request, and the countdown measures the time left until it aborts the stalled connection. Versions earlier than v2.1.185 showed a differently worded banner after 10 seconds.

No action is needed to dismiss the banner, because it disappears when data flows again or a retry succeeds. A banner that returns on every attempt should be investigated as a network issue.